**Duplicate key files that stay out of an upload in Claude Code**

A copy of a key file can end up with an altered name, such as `kubeconfig (1).yaml` or `id_rsa copy`. On September 22, 2026, Claude Code 2.1.280 extended its handling of key files so that renamed copies like these also remain on the local machine and are left out of the upload. The improvement applied to uploads made by the `/ultrareview` command.